Whether Anthropic operates the Claude models behind the desktop app depends on which cloud an organization picks. Choosing Microsoft Foundry means Anthropic runs them as an independent processor for Microsoft. Choosing Google Cloud or Amazon Bedrock means that provider processes conversation data in the selected region or routing option, with no user data, prompts, or completions sent from the app to Anthropic. Certain models also carry data retention and data sharing requirements of their own. This provider choice is part of setting up Claude Desktop on 3P, short for Claude Desktop on a third-party provider.